Better performance and availability are the reasons to use global routing, where Claude inference may run in any available geography. A workspace migrated from the legacy US-only opt-out permits only `"us"` and defaults to it, so two updates are needed if its data residency requirements have changed. The workspace must permit `"global"` and must fall back to `"global"` when a request names no geography, which means adding it to `allowed_inference_geos` and assigning it to `default_inference_geo`.